**The connector's listing and dashboard**

The connector's listing and the connector's dashboard are two things an organization gets by submitting a remote MCP server to Anthropic's directory as an MCP connector. On the listing, the organization edits the connector's details and its authentication configuration. The dashboard shows the server's health and its usage by tool. A plugin's **Usage** tab doesn't break usage out by tool.